Two former colleagues compare problems over lunch. One manages a marketing team that wants to do more with Claude and does not know where to find suitable tools. The other founded a small software company and cannot work out how to get in front of teams that already use Claude.

The Claude Marketplace, announced on September 23, 2026, is meant for both of them. According to Anthropic, it gives customers a single destination to find the right tools and services for expanding how they use Claude. For builders and partners, Anthropic says it offers an easier way to reach teams using Claude.

The manager can explore connectors and plugins, agents and products, and service partners there. The founder can be listed by creating a connector or plugin, by applying to list a Claude-powered agent or product, or, for consulting or systems integration, by joining the Claude Partner Network.